GKE Workload Identity is what a Google Kubernetes Engine (GKE) cluster needs enabled before its workloads can federate to the Claude API using Google-signed tokens. With it on, bind the Kubernetes service account to a Google service account by annotating the `ServiceAccount` object:

```yaml
apiVersion: v1
kind: ServiceAccount
metadata:
  name: inference-worker
  namespace: prod
  annotations:
    iam.gke.io/gcp-service-account: inference-worker@my-project.iam.gserviceaccount.com
```

The resulting token is what Anthropic's Workload Identity Federation (WIF) exchanges for a short-lived Claude API access token.